**Post-incident review (hypothetical): a debug flag that logged too much**

*System.* A worker for Claude Managed Agents self-hosted sandboxes (beta) on the Claude API. The worker polls an environment's work queue, claims work items and serves sessions.

*What happened.* An engineer chasing a bug made the worker print every claimed work item in full, along with each tool output. The log file sat on a volume that several sandboxes mounted.

*Finding 1: the session credential was logged.* A work item can carry a per-session `secret` (`Secret` in C# and Go). The worker uses it in place of the environment service key, and it is the credential that memory store endpoints require. It should travel only into the sandbox that serves its session. Logging it is never acceptable, and shared volumes and images are off limits as well, so this change broke two rules.

*Finding 2: session content piled up unmanaged.* Conversation content and tool outputs pass through the worker and remain in our environment. Anthropic has no view of what the worker does with them after delivery, so nobody upstream could have flagged or removed the file. Retention, redaction and deletion follow our own policies and are ours to carry out.

*Finding 3: the service key was nearby.* Reviewers found `ANTHROPIC_ENVIRONMENT_KEY` in an environment file on the same volume. This key authorizes polling the queue and submitting results, and it belongs in a secrets manager rather than in environment files or sandbox images.

*Actions.*
1. Rotate the key now. Suspected exposure is enough, and revocation applies on the worker's next call.
2. Move the replacement key to the secrets manager.
3. Strip `secret` from all log statements.
4. Delete the log file.